When an organization is deleted, two things happen to its Security posture audit trail. Its own keys cease to work at deletion, so they can no longer read anything. The recorded attestation activities, however, are not erased by the deletion. They document who attested to which control on the claude.ai Security posture page, and they stay under a retention period of 6 years, which is how long the Activity Feed of the Compliance API keeps activities.